**How do I get a streamed response from Claude in Rust?**

*I've been calling `create()` in the Claude API Rust SDK and it works fine. What's the method for getting the response piece by piece?*

Use `create_stream`, the streaming counterpart of `create()`. It lives on `client.messages()` and takes your request params:

```rust
let mut stream = client.messages().create_stream(params).accumulate().await?;
```

The part that starts the streaming request is `client.messages().create_stream(params)`. Awaiting it gives you a stream of events that you read one at a time with `stream.try_next().await?`. The `accumulate()` call in the middle is there so that the stream also assembles the complete message, which you can fetch afterward with `stream.final_message().await?`. The binding is declared `mut` for the event loop that follows.